When Claude's tools in Claude Desktop on 3P need to reach a host that has only IPv6, the workspace VM needs an IPv6 address of its own. The connection runs through the device, so the device must already have working IPv6. Support is limited to macOS and Windows. The boolean that assigns the address, introduced in version 1.52386.0, is `workspaceVmIpv6Enabled`.